# Sessions in the Code tab of Claude Desktop

The Claude Desktop app holds chat, Cowork for longer agentic work, and the **Code** tab, which is Claude Code. The unit of work in the Code tab is the *session*: a single conversation with its own chat history. Sessions appear in the sidebar, several can run at the same time, and each one runs on your own machine, in the cloud, or over SSH.

Much of what a session offers concerns checking the work. You can review diffs and comment on them, then follow the resulting pull request through CI. The Browser pane previews your running app while Claude verifies its own changes, and you can open external sites alongside that preview. For an iOS app, the iOS Simulator pane shows Claude running and testing it.

The workspace itself is adjustable. The chat, diff, browser, terminal, and file editor are panes that you can arrange side by side. When something comes up mid-task, a *side question* draws on the session's context without derailing the session.

A session can also reach past the project. External tools such as GitHub, Slack, and Linear can be connected to it, and you can let Claude open apps and control your screen. Parallel sessions are not sealed off from each other either: from one session, you can let Claude check on your other sessions, send them messages, or archive them.